**Q: Are the build steps in Anthropic's FDE agent playbook strictly sequential? I assumed evals must be finished before anything touches production.**

They overlap in practice. Phase 3 of the forward deployed engineering (FDE) team's playbook, "Build, evaluate, and prove it in production," typically runs in five steps: build a prototype, create the evals that define what good looks like, hillclimb (refine) the agent against those evals, set up production, and run the agent in production shadow mode alongside the team that does the work today. The FDE team keeps adding to the evals and hillclimbing through production shadow mode, so the evals aren't closed beforehand. It still finds it useful to start the steps in that order.